`kubectl port-forward` connects your client to the old server when you correct records after a self-hosted Claude Managed Agents database restore on Kubernetes. It forwards the server's port 8400 to `127.0.0.1`:

```bash
server=$(kubectl -n cma-server get deployment -l anthropic.com/role=server -o jsonpath='{.items[*].metadata.name}')
kubectl -n cma-server port-forward --address 127.0.0.1 svc/$server 8400:8400
```

The variable `$server` holds the name of the server's Deployment. Leave the forward running, open a second terminal, point your client at the server there, and keep using that terminal for the remaining steps.